**Q: We pin `ANTHROPIC_DEFAULT_SONNET_MODEL` to Claude Sonnet 5.5. Does that mean Claude Code's auto mode classifier runs on Sonnet 5.5 as well?**

No, not for the client-side classifier. Claude Code 2.1.288, released October 2, 2026, changed the client-side auto mode classifier, the safety classifier that auto mode uses on the client, to ignore an `ANTHROPIC_DEFAULT_SONNET_MODEL` pin that names Claude Sonnet 5.5 or Opus 5.5. In those two cases the classifier uses Claude Sonnet 5 instead.

With your pin set to Sonnet 5.5, the client-side classifier therefore runs on Claude Sonnet 5. The release note named only those two pinned models, Sonnet 5.5 and Opus 5.5, and only the client-side classifier.